Two conditions end Anthropic's example loop for running the beta browser toolset without the tool runner. Either Claude's response contains no toolset calls, or ten turns have passed. Until then, each pass sends a request, saves the response content under the `assistant` role, works through the calls in order, and saves their results under the `user` role. The Python and TypeScript SDK versions both hold the limit in a constant named `MAX_TURNS`.

```typescript
const MAX_TURNS = 10;
for (let turn = 0; turn < MAX_TURNS; turn++) {
  const response = await client.beta.messages.create({
    model: "claude-opus-5-6",
    max_tokens: 1024,
    tools: [browser.toJSON()],
    messages
  });
  messages.push({ role: "assistant", content: response.content });
  // collect calls, break if calls.length === 0, build results
  messages.push({ role: "user", content: results });
}
```